`cache_control`, the metadata that enables prompt caching, can be set on the inner content blocks returned by a tool handler in the Claude API's Go SDK tool runner (beta). It cannot currently be set on the outer `tool_result` block that wraps them, as the runner exposes no hook to modify that block. The handler, which is the Go function implementing the tool, fills in the `CacheControl` field of the text block it returns.

```go
return anthropic.BetaToolResultBlockParamContentUnion{
	OfText: &anthropic.BetaTextBlockParam{
		Text:         fmt.Sprintf("Found 3 documents matching: %s", input.Query),
		CacheControl: anthropic.NewBetaCacheControlEphemeralParam(),
	},
}, nil
```